**Q: How do I give Claude Code's `/ship` access to open pull requests on GitHub? We also have GitHub Enterprise at work.**

Sign in through the GitHub CLI, which you only need to do once. Install version 2.63 or later of the GitHub CLI, then run this in your shell:

```bash
gh auth login
```

For GitHub Enterprise, add the `--hostname` flag and replace `<host>` with your Enterprise host:

```bash
gh auth login --hostname <host>
```

That sign-in is what lets `/ship` open pull requests on GitHub. You also need Claude Code v2.1.333 or later to use `/ship` with GitHub, and you run the command in your local clone.